**One conversation, step by step: plays and adoption in Common Room's manager-report skill**

This sequence follows the instructions that the manager-report skill in the Common Room plugin gives Claude, using an illustrative conversation.

**First request.** The user asks which plays their team worked. Claude calls `commonroom_list_objects` with objectType `Me` to read the caller's `id` and `personas`, then lists objectType `Persona` with a `stringFilter` on the field `managedBy`, op `eq`, and that id as the value. Any ids found go into `filters.personaIds`, which also covers sub-teams. The lookup is done once per conversation.

**An empty result.** In this case nothing comes back, which means that the caller manages no team in Common Room. The team in `Me.personas` is an acceptable fallback only when the user says it is theirs, and this user has not said so. Claude asks which team.

**A team name.** The user answers "BDR". Claude lists Personas and matches the abbreviation to "Business Development Representative".

**The plays.** Assuming the caller is allowed to query that team, Claude requests `records` by `["segment"]` with `repMetrics: ["recordsActioned"]`, sorted descending, limit 10, and then splits the top 3 by rep. A row with a null segment is work outside any play.

**A named play.** The user asks about one play. Claude searches objectType `Segment` with a `stringFilter` on `segmentName` using `like`, and either asks or states which match it chose, because near-duplicates are common.

**Adoption.** The last question is how many reps use the product. Claude queries `repsActive` and `repCount` with `groupBy: []` for the team. Adoption has no per-rep grouping, so for one person Claude reads `repId` from `groupBy: ["rep"]` and filters with `memberIds`.